**Reference: where things appear in Claude Duet**

Claude Duet is a research preview of Claude for invited users on Pro, Max, and Ultra plans in the US, India, Indonesia, Brazil, and Japan. Its activity is spread across four places in the app.

| Place | What you find there |
|---|---|
| Main thread | Your ongoing conversation, plus posts when a task is done or needs your decision |
| Channels | Separate conversations that you start for different topics |
| **Tasks** tab | What Claude Duet is working on, with tasks that need your input highlighted |
| **Make** tab | Finished work |

The main thread stays in one place, which is how Claude Duet picks up where you left off. It also stays quieter, because work in progress is shown in the **Tasks** tab. Channels are useful when you want subjects kept apart, and all of them share the same memory.

Suppose you ask for a slide deck summarizing last quarter. You describe the need, and Claude Duet decides which apps to use and how much effort to spend. While it works, the job is visible in **Tasks**, where it's highlighted if your input is required. When the deck is done, Claude Duet posts in the main thread and the file appears in **Make** for you to review and edit. Research briefs, financial models, and dashboards also come back as editable files.

One step is left at that point. Claude Duet may tell you the task looks finished, but marking it as completed is something only you can do.